# Ask or search? A decision guide to ambiguous queries in the enterprise-search plugin

The enterprise-search plugin in the GitHub repository anthropics/knowledge-work-plugins lets one query search a company's connected tools, such as chat, email, documents and wikis. Its search-strategy skill tells Claude how to treat a query that could mean more than one thing. For an ambiguous query, the skill prefers one focused clarifying question over a guess, but it restricts when that question is allowed.

**Ask the question only when:**

- the query has genuinely distinct interpretations that would produce very different results, or
- the ambiguity would significantly affect which sources to search.

**Do not ask when:**

- the query is clear enough to produce useful results, or
- the ambiguity is minor and can be resolved by returning results from multiple interpretations.

The last condition gives Claude a way to handle small uncertainty without interrupting. When two readings are close, the skill has Claude cover both in the results and skip the question.

The skill shows the shape of a good question with a made-up case:

```
Ambiguous: "search for the migration"
→ "I found references to a few migrations. Are you looking for:
   1. The database migration (Project Phoenix)
   2. The cloud migration (AWS → GCP)
   3. The email migration (Exchange → O365)"
```

In this sample, the reply reports that references to several migrations turned up, and it offers them as numbered options. The user can answer with a single choice. A database move, a cloud move and an email move are separate projects, so the query falls under the first condition for asking.